Enterprise Frontier Safeguards (EFS), the beta Zero Data Retention offering for eligible organizations using Claude's most capable models, is not a HIPAA-eligible service. A Business Associate Agreement (BAA) with Anthropic does not cover it. For that reason, protected health information (PHI) must never be sent to a workspace that uses EFS.